**Do parallel tool results have to go back in the order Claude asked for them?**

We've been sorting our results to mirror the order of Claude's requests, thinking position is how it pairs them up.

The pairing is done by ID. When Claude requests several tool calls in one Claude API response, every tool use block (one request to run a tool) gets a unique ID, and each result you return must carry the matching ID in its `tool_use_id` field. Say Claude sends calculator block ab3 for 10 + 10 and block po9 for 30 + 30. Your server can reply with po9's output of 60 first and ab3's output of 20 second. Claude can still match each result to the correct request, even though the order differs.